A user who wants to operate the Oracle AI Data Platform (AIDP) Databricks Migration Toolkit by describing tasks in natural language can find a plugin for that purpose in the Claude plugin marketplace on claude.com. Oracle made it, and its listing describes it as the way to "Drive the Oracle AI Data Platform (AIDP) Databricks Migration Toolkit in natural language." The plugin's name is Oracle AI Data Platform Workbench Databricks Migrator.